A freelance illustrator-turned-developer maintains a children's story generator from his apartment. He limited his Claude organization to his server and his home connection, and it worked for weeks. One morning the Claude Console shows **Your current network can’t access this organization**, although he changed nothing.

A likely cause is his home address. IP allowlisting, in beta, compares the public IP address of each covered request with a fixed list, and home and mobile addresses can often change without notice. Once the address changes, the old entry stops matching and he is blocked at his own desk.

Anthropic recommends selecting **Allow admins to access this settings page from any IP address** in the Claude Console. With it selected, an admin can still open the allowlist settings and add the new address. The downside is that an attacker who compromises an admin's session could edit the list remotely too.